# The Flipsnack Connector for Claude: An Overview

Flipsnack is a platform for creating, publishing and sharing digital flipbooks. Catalogs, magazines, brochures and reports are typical examples. The Claude marketplace lists a Flipsnack connector that lets a person work with the flipbook collections in their Flipsnack account from Claude. Its listing sums up the scope in six kinds of work: finding, creating, updating, sharing and embedding flipbooks, and getting analytics for them.

## Who can use it

Two conditions apply together. The user needs admin access to a Flipsnack workspace, and that workspace must be on a paid plan.

## How it connects

The connector works through Flipsnack's own API. To connect, the user signs in with their Flipsnack account through OAuth. Every call that the connector makes afterward is limited to the account used for that sign-in, so the catalogs and reports that Claude can reach are the ones in that account.

## Where Claude stops to ask

Three operations are marked as destructive in the Flipsnack connector:

1. Updating a collection
2. Replacing a collection's reader permissions
3. Deleting a collection

Because of that marking, Claude asks before running any of the three. A user who tells Claude to rename a magazine, swap the list of people allowed to read a private report, or remove an old brochure will be asked first, before the change is made in Flipsnack.